**From notebook to production with Claude legal summarization**

*The prompt passed our evaluation, so I told my lead that deployment is just wrapping it in an endpoint. Anything I've overlooked?*

Three considerations remain once the prompt itself is good.

Liability comes first. Errors in summaries could create legal liability for your organization or clients, so understand those implications and state that the summaries are AI-generated and should be reviewed by legal professionals.

Input variety is second. Documents might arrive as PDFs, Word documents or text files, and your extraction pipeline has to convert every format you expect.

Throughput is third. A long document with many tokens might take Claude up to a minute to summarize, so large collections benefit from parallel API calls. Anthropic's rate limits determine how many can run in parallel.